Before a partner meeting, a venture analyst needs hard numbers on an AI-powered terminal company: money raised, how many developers use it, how far it has reached into large enterprises, and how much agent activity runs through it.

For Warp, the figures published in the August 26, 2026 article on claude.com were these. The company had raised $73M. Each month, 800K developers built on Warp, and 56% of the Fortune 500 used it. On agent activity, 10M Claude Code sessions had run inside Warp to date, at more than 400K per week, and there had been 40M total Warp Agent conversations. These numbers describe Warp as of that date, so the analyst should attach August 26, 2026 to them in her notes. The same profile gives Warp's founding year as 2020, with Zach Lloyd as founder and CEO.